The `/regulatory-legal:cold-start-interview` skill in Anthropic's claude-for-legal repository observes that companies differ widely in how they set their materiality threshold, the filter that decides which regulatory developments reach them and how fast. Its illustration concerns speeches by agency commissioners: "a company under a consent decree cares about speeches; a company the agency has never heard of can ignore them." The skill has the user rate example developments to build a threshold of their own.